"Velocity bet" is the phrase Austin Ray, Staff Software Engineer at Ramp, used for the company's practice of building for future models. Speaking on Office Hours with Boris Cherny, he laid out the reasoning behind the bet: the things a team would put in place to make agents work really well now will become technical debt very quickly, and that debt slows the team down. Aiming a little further into the future, or sometimes a lot further, gets the team further with the resources it has.